An account executive has a confidentiality agreement that looks clean to him, and he wonders what it takes for it to be cleared for signing. Under the nda-review skill of Anthropic's commercial-legal plugin (claude-for-legal repository), the answer is GREEN, the bucket that routes an NDA to signature, and it has two conditions. The agreement must satisfy every position in the team's playbook, and no term in it may trigger a RED flag under that same playbook. RED is the skill's "stop, talk to legal first" result.

Looking clean is not the test. The skill tells Claude to confirm each playbook check against `~/.claude/plugins/config/claude-for-legal/commercial-legal/CLAUDE.md`, the plugin's config file, before it calls the result GREEN. If even one of the team's positions is not met, the account executive's agreement does not qualify.